**Q: What does the Mercury plugin for Claude actually do?**

It links your Mercury account to Claude so that you can handle your finances from where you are already working. The plugin, listed in the Claude marketplace under the name Mercury, covers three kinds of work. You can use it to understand and analyze your finances, to organize and categorize transactions, and to set up payments and transfers for approval in Mercury. Mercury is a fintech company, not an FDIC-insured bank. The plugin's listing also says that AI-generated responses and suggested actions may vary and are not guaranteed, so review the outputs before you take action on them.